A host application built on the Claude Agent SDK for TypeScript may want a plugin reload turned down whenever the session is occupied. Version 0.3.325 made that possible: the host can ask for the reload to be refused as long as the session is busy. The request goes through `Query.reloadPlugins()`, and the addition that enables it is named `refuseIfBusy`.